**`sandbox.excludedCommands` for `docker` in Claude Code**

`sandbox.excludedCommands` is the Claude Code setting that lists patterns for commands that can run outside the Bash sandbox, and it is the fix when `docker` commands fail there. Add a pattern covering only the `docker` commands you need, as in this list value:

```json
["docker compose *"]
```

Have Claude leave `cd` out of these commands, since `cd` can keep a command sandboxed. Keep the pattern narrow, because a matching command can run with the same access to files and hosts that you have.